**Should a library let developers type their own signing key?**

Leila maintains an open-source MCP client SDK. Her draft interface for callback-based alerts has a plain text field where application developers enter a signing key, and her sample code fills it with "changeme".

The MCP Events extension (SEP-3415, created 2026-10-05, status Final) advises against that design. For webhook subscriptions made with `events/subscribe`, client SDKs SHOULD generate `delivery.secret` for the application, and SHOULD NOT expose an interface that encourages hand-picked values.

The secret is the HMAC key for the events that the server POSTs, and it has to come from the client side because the server never generates one. Leila's SDK should produce 24 to 64 random bytes, base64-encode them and prepend `whsec_`. A value like "changeme" would fail anyway: servers MUST reject secrets outside that format with `InvalidParams`.